Standard Go and Rust formatting can be applied automatically in Claude Code by a hook, a command that runs in response to an event. The claude-automation-recommender skill from the claude-code-setup plugin identifies each language by one file. A Rust project is recognized by `Cargo.toml` and a Go project by `go.mod`. For the first, the skill suggests a PostToolUse hook running rustfmt; for the second, a PostToolUse hook running gofmt.